**MCP server requirements for Enterprise-Managed Authorization**

Enterprise-Managed Authorization lists two steps for a Model Context Protocol (MCP) server. The first is to use an authorization server that accepts ID-JAGs (Identity Assertion JWT Authorization Grants), the tokens that an enterprise identity provider (IdP) issues to MCP clients. The second step is optional: integrating with IdP admin APIs. Here the server publishes its resource descriptor, which lets enterprise administrators configure access policies in their IdP admin console.